**Q: What's the overall procedure for getting Qt5 working with the Zoom Video SDK on Linux? I'd like the big picture before I start typing commands.**

The Qt5 dependencies guide in the partner-built Zoom plugin (in Anthropic's knowledge-work-plugins repository) lays out four steps, in this order:

1. Extract the SDK archive, `zoom-video-sdk-linux_x86_64.tar.xz`.
2. Copy the Qt5 libraries bundled in the SDK samples into the SDK library directory, `lib/zoom_video_sdk/`.
3. Create unversioned symlinks, meaning links such as `libQt5Core.so` that point to the versioned file `libQt5Core.so.5`.
4. Set the library path by appending that directory to `LD_LIBRARY_PATH`.

All four steps work with the SDK's own Qt5. The guide warns that the Zoom SDK requires those bundled libraries and that system Qt5 should not be installed.